`client.Beta.Organization.Invites.Delete` is a beta method in the Anthropic Go SDK that deletes an organization invite. It sends DELETE /v1/organizations/invites/{invite_id} and returns `*anthropic.BetaOrganizationInviteDeleteResponse` along with an `error`. The argument list is short: a `context.Context` and the invite ID as a string, with no params struct. `client.Beta.Organization.Invites.Get`, which retrieves an invite, has the same two arguments.

```go
client.Beta.Organization.Invites.Delete(ctx context.Context, inviteID string) (*anthropic.BetaOrganizationInviteDeleteResponse, error)
client.Beta.Organization.Invites.Get(ctx context.Context, inviteID string) (*anthropic.BetaOrganizationInvite, error)
```